**Q: Quick sanity check on the Zoom Video SDK for Windows: my event listener gets registered before I join the session, not after?**

Correct. The delegate, meaning your subclass of `IZoomVideoSDKDelegate` that receives event callbacks, is registered with `sdk->addListener(new MyDelegate())` before joining. The "SDK Architecture Pattern" guide in the partner-built Zoom plugin (anthropics/knowledge-work-plugins) marks this with the comment "Register delegate BEFORE joining" and uses a fixed order: add the listener, initialize the SDK, then join.

```cpp
// Register delegate BEFORE joining
sdk->addListener(new MyDelegate());

sdk->initialize(initParams);
sdk->joinSession(context);
```

In this sequence `initParams` is a filled `ZoomVideoSDKInitParams` and `context` is a filled `ZoomVideoSDKSessionContext`. Events such as `onSessionJoin` then arrive in the delegate.